Bun was originally written in Zig. Co-founder Jarred Sumner chose the language because it offered C-level performance with radical simplicity, which Anthropic's July 16, 2026 code migration article calls ideal for a solo founder "writing Bun in 1 year in a cramped Oakland apartment pre-LLM." That simplicity came with known tradeoffs. By 2026, the article reports, Bun's CLI was getting over 10 million monthly downloads and was used extensively within Claude Code.